`system` is an optional top-level parameter of the Claude Messages API that holds the system prompt. A system prompt provides Claude with context and instructions, such as a particular goal or role. The value is either a string or an array of text blocks (`TextBlockParam`). This request uses the string form:

```json
{
  "model": "claude-opus-5-5",
  "max_tokens": 1024,
  "system": "You are a patient math tutor.",
  "messages": [{"role": "user", "content": "Hello, Claude"}]
}
```